An analyst is profiling a retailer whose accounting year doesn't end in December. He has annual revenue, a trailing earnings figure and a share price, and each covers a different span of time.

Two Data Integrity Rules in the tear-sheet skill of the S&P Global plugin (anthropics/financial-services repository) tell Claude how to handle dates.

Rule 3, "Dates matter," requires noting the fiscal year end or reporting period, without assuming that the calendar year equals the fiscal year. Market data such as stock prices and market cap should include an "as of" date.

Rule 4 forbids mixing reporting periods. The skill's example is FY2023 revenue alongside LTM (last twelve months) EBITDA, which must be labeled distinctly. Like all ten Data Integrity Rules, these two override everything else in the skill.